While reviewing a pull request for a Mac app that hosts remote design critiques, a senior engineer notices that the webcam and microphone are switched on in the same breath as the request to enter the call. She wants a reference for when they should start.

The macOS Lifecycle Workflow in the Zoom plugin, a partner-built Claude plugin in Anthropic's knowledge-work-plugins repository, gives one for Zoom Video SDK apps. Step four of its operational sequence says: "Start media after join confirmation." Media here means camera, microphone and share, as the matching flowchart stage shows:

```mermaid
flowchart TD
  D[Join session] --> E[Start camera/mic/share]
```

Her review comment can ask the author to move the camera, microphone and share startup so that it runs once the join has been confirmed, and not at the moment the join is requested.